Six mistakes can undermine a product dashboard: showing vanity metrics, showing too many metrics, giving no comparison for the numbers, letting the dashboard go stale, building an output dashboard that tracks team activity, and serving one dashboard to all audiences. That list of six dashboard anti-patterns belongs to the metrics-review skill, which Anthropic ships in its product-management plugin for reviewing and analyzing product metrics.